**The "Anthropic apps - Claude Code and computer use" module**

"Anthropic apps - Claude Code and computer use" is a module of the Claude Academy course "Building with the Claude API." It opens with a lesson called Anthropic apps and continues with Claude Code setup, Claude Code in action, and Enhancements with MCP servers. MCP stands for Model Context Protocol, the subject of the module just before this one.